**Worked example: moving a Python service to Claude Opus 5.6**

A team runs a question-answering service on the Claude API with the Python SDK. Its previous model was one of those on which thinking, Claude's reasoning before an answer, is off until the request sets `thinking`. The service never set it. Claude 5 and later models, including Claude Opus 5.6, think by default, and the switch raises four issues.

*The parser crashes.* The service read `response.content[0].text` from the returned message. When a response includes thinking, its first block is a `thinking` block, which has no `text` field. The team now picks blocks by `type`:

```python
texts = [b.text for b in response.content if b.type == "text"]
```

*Hard questions get cut off.* Their `stop_reason` is `max_tokens`, which means thinking and text together hit the limit. The old limit fit an answer alone. The team raises `max_tokens` for requests that need the reasoning and lowers effort for those that don't.

*Costs go up.* Thinking is billed as output, so unchanged code now pays for it. The team records `usage.output_tokens_details.thinking_tokens`, lowers effort, and compares the new figure with the old one.

*The team wants readable thinking in its logs.* Many models default `display` to `"omitted"`, which returns a signature and no text. The team sets `display` to `"summarized"` inside the `thinking` parameter so that it doesn't depend on the default.